Analysts at a solar installer want agents that pull code from GitHub, split a forecasting job among several helpers, remember past runs and repeat weekly. The engineer would prefer to run the work on the company's own machines and keep billing in Google Cloud.

Claude Managed Agents is available through Claude Models on Google Cloud (Anthropic managed), the Claude API that Anthropic runs and Google Cloud bills. It includes sessions and these beta features: agent configurations, async tools, cloud sandboxes, self-hosted sandboxes, event deltas, GitHub access, memory stores, multiagent orchestration (dynamic workflows and session threads), outcomes, permission policies, scheduled deployments, session budgets and vaults.

His plan combines self-hosted sandboxes with memory, so one check comes first. The offering's "Features not supported" list has entries on memory stores and workers, and anyone planning self-hosted sandboxes should read them before building.